An associate at a law firm is staffed on several transactions at once. A partner asks her which deals she has open and where the lease agreements are filed in one of them, and she does not remember how that deal's folders are arranged.

Intralinks DealCentre AI, an MCP server on the Claude marketplace that connects Claude directly to a user's deals, handles both requests. It lets Claude list and inspect deal records, which covers the partner's first question. It also lets Claude browse and search a data room's folder structure, which helps with the second. Among the server's tools are `get_all_deals`, `get_deal`, `get_data_room_index`, `get_deal_contents` and `search_deal_contents`. According to the listing, each call is scoped to the documents she is already permissioned to see in DealCentre.